A controller at a construction company wants her analyst, Tom, to maintain the list of job codes attached to Claude usage and review what each job costs. Tom can't do either yet, and she needs to know what access to request.

Project tags in Claude Enterprise split these tasks by role:

- **Creating tags and managing their values** requires Primary Owner, Owner, or a custom role with Owner access or with Tags set to "Can manage."
- **Viewing spend by tag** requires Primary Owner, Owner, or a custom role with Analytics view and Billing view access. The report is at Organization settings > Spend > Usage > Spend by tag.
- **Creating API keys** requires the Primary Owner.

A custom role with Tags set to "Can manage," Analytics view, and Billing view covers both of Tom's tasks. If he later needs an API key, the Primary Owner must create it.